It is early January, and Jun, a landscape gardener who bills his own clients, has a stack of December invoices and a finance dashboard that Claude made for him last month. His plan was to paste the new rows in by hand and hope that the totals and styling survived.

Claude can do the update for him. Jun uploads two things together: the existing dashboard file and the new invoice records. Then he writes something like: "Here's my dashboard from last month and my new December invoices. Can you add the new data and update the monthly totals?"

Claude adds the latest data while keeping the same formatting and features. To attach both files, Jun clicks the (+) in the chat bar and browses for them, or drags and drops them into the chat box.